**`axt-verify` exit status `2`**

Exit status `2` from `axt-verify`, Anthropic's open-source verifier for the Access Transparency transparency log (beta), means a usage or configuration error. There are four causes: a missing or malformed flag, no `ANTHROPIC_COMPLIANCE_ACCESS_KEY`, a key the API rejects with `401` or `403` before any checkpoint has verified, and a state file that cannot be read or belongs to another origin (another log's identifying string). The key is supplied through the environment:

```bash
export ANTHROPIC_COMPLIANCE_ACCESS_KEY="<your Compliance Access Key>"
```